Noor, an indie game developer, lets Claude operate her level editor from the terminal. There are a few personal apps on her Mac that she never wants Claude to control, and she has been searching the terminal for somewhere to list them.

The list lives in the Desktop app. Computer use lets Claude open apps, click and type, and it exists in both the Desktop app and the Claude Code CLI. Noor adds her apps under **Denied apps** in the Desktop app's Settings, and the CLI uses that same list. This requires Claude Code v2.1.339 or later, which she can check with:

```text
claude --version
```

If her version is older, she needs to update Claude Code. In the CLI, computer use runs on macOS only, for Pro, Max and Ultra plans, with a public beta for Team and Enterprise.